A product manager who codes on the side submits a refactoring task at claude.ai/code and leaves the browser tab open all evening, afraid that closing it will cancel the work. His sidebar is also filling with old sessions.

He can close the tab. Closing it or navigating away doesn't stop a Claude Code cloud session, which runs on cloud infrastructure instead of his laptop. The session continues in the background until Claude finishes the current task, and then it idles. This also means closing the tab is not a way to halt work he no longer wants.

For the clutter, the sidebar offers two choices. Archiving a session hides it from his list, and deleting a session is the other option.